**Plugins and Skills tabs in Claude Tag's Add dialog**

The **Plugins** and **Skills** tabs sit in the dialog that opens from **Add** under **Claude's access** on a Claude Tag place's page. They list the plugins and skills that are already on the **Skills and plugins** tab of **Claude's access**, so one of them can be given to that place without a bundle. On the page of a Slack workspace or a Slack channel, an Owner of the Claude organization can also search the rest of the organization's library from the same dialog.